`POST /v1/vaults/{vault_id}/credentials/{credential_id}/mcp_oauth_validate` is a beta endpoint of the Claude API that validates an MCP OAuth credential held in a vault. It does this by live-probing the credential against the MCP (Model Context Protocol) server configured for it. The path takes two string parameters: `vault_id` identifies the vault containing the credential, and `credential_id` is the unique identifier of the credential to validate. The endpoint belongs to the Managed Agents beta and is called with `anthropic-beta: managed-agents-2026-04-01`.